After a junior analyst forwarded an unchecked Claude summary to a client, the team manager wanted to know whether skipping verification was one person's lapse or a wider habit worth coaching.

Anthropic's AI Fluency Index (February 2026) offers context. Among 11 fluency behaviors tracked across 9,830 Claude.ai conversations, the five seen least often were identifying when AI might be missing context (20.3%), defining the audience for the output (17.6%), questioning AI reasoning that doesn't hold up (15.8%), consulting AI on approach before execution (10.1%), and checking facts and claims that matter (8.7%). Fact-checking ranked last of all. These figures count only what appeared within the conversations themselves. The manager can build a coaching checklist from those five: name the audience, discuss the approach first, ask what context is missing, challenge weak reasoning, and verify the claims that matter.